Anthropic's code execution tool for the Claude API fits one need in particular: Claude has to run code in a sandbox, and the developer doesn't want to manage that sandbox. The tool supplies a container hosted by Anthropic. File and bash sub-tools are built into the container. As a server-side tool, code execution is declared in `tools` and involves no execution on the client.